**Requirements of the claude-quickstarts `agents` project**

The `agents` project in anthropics/claude-quickstarts, an educational implementation of LLM agents using the Claude API, lists four requirements:

- Python 3.10+
- A Claude API key, set as the `ANTHROPIC_API_KEY` environment variable
- The `anthropic` Python library, version 2.0 or later
- The `mcp` Python library, version 2.0 or later

Both libraries have the same minimum version, 2.0.